Either Claude Opus 4.8 or Claude Opus 4.7 is the destination that Anthropic named on May 28, 2026 for fast mode requests that had to be migrated. Fast mode is the option for running a model faster than normal, and on Opus 4.8 it was then a research preview reaching 2.5x normal speed. The requests that needed moving were those sent to Claude Opus 4.6, because Anthropic's changelog said that fast mode for that model was deprecated.